**No captured traffic yet, just source code. Is there a quick way to spot code that edits conversation history before it reaches Claude Sonnet 5.5?**

Run `prefix_diff.py` from the Claude API preserved-thinking migration workflow with its `--scan` option, which greps a repository for the usual culprits. On Sonnet 5.5, each `thinking` block's `signature` records the `system` prompt, the set of `tools`, and every earlier message, so code that rewrites those breaks the block. Once you have captured request bodies, use the script's main job: it diffs consecutive requests, looking at the parts that the preserved-thinking check compares, and labels each difference with the API's own vocabulary. The script is dependency-free Python 3 and needs no credentials.